An assistant principal would like each part of a lesson color-coded, green for warm-up and blue for practice. The school's printers, however, only produce black-and-white copies.

On the Word path of the `k12-lesson-plan-creation` skill in anthropics/k12-teacher-skills, where the `lesson.json` content file becomes Word documents, that color scheme is ruled out. The Word documents use minimal color so they print cleanly in black-and-white, and the skill says not to set per-section or per-phase colors.

Styling on this path goes through the `theme` fields: `primary`, `title_size` and `body_size`. These apply to every document, so a change to the body text size reaches the lesson plan, the observation template and any student materials alike. The assistant principal can ask for larger type across the package, but the warm-up and practice phases do not get colors of their own.